# Troubleshooting: `ant --debug` output is missing from a redirected file

**Symptom.** You ran a command with `ant`, the CLI for the Claude API, added `--debug` to capture the HTTP traffic, and redirected the output to a file. The request and response trace is not in the file:

```bash
ant --debug beta:agents list > out.txt
```

**Cause.** The shell's `>` operator redirects standard output only. The `ant` CLI sends its `--debug` trace to the other stream, standard error (stderr).

**Fix.** Redirect stderr with `2>`:

```bash
ant --debug beta:agents list > out.txt 2> debug.log
```

**How to confirm it worked.** Open `debug.log`. For this command, which lists the beta agents resource, the trace shows the request line `GET /v1/agents HTTP/1.1` followed by `Host: api.anthropic.com`. The response headers and body are part of the same trace.

**A related surprise.** The authorization line in the log reads as follows:

```text
Authorization: Bearer <REDACTED>
```

That placeholder is expected and does not point to a broken credential. API keys are redacted whenever the CLI prints debug output, so the trace shows the header and its Bearer scheme without revealing the key.

**Other commands.** Nothing here is specific to agents. Since `--debug` can be added to any `ant` command, the same redirection captures what the CLI sends to and receives from the API for `ant models list` or `ant messages create`.